The `budget` object of a Claude Managed Agents session (beta `managed-agents-2026-04-01`) nests two levels deep. Its outer level has `type` and `max_list_cost`, and `max_list_cost` holds `amount` and `currency`:

```json
"budget": {
  "type": "limit",
  "max_list_cost": { "amount": "2500", "currency": "USD" }
}
```

The object defines a hard spend limit, measured at list prices and available only in USD. `amount` is an integer string of cents, so this example caps the session at $25.00. One shape serves two requests: creating a capped session with `POST /v1/sessions`, and updating its cap afterwards with `POST /v1/sessions/$SESSION_ID`.